Telling a coding agent to "fix the validation" does not say what the flaw is or what should replace it. A comment such as "The error handling is too generic—add specific validation for email format and password length" does a better job of guiding the next revision. Anthropic offers this comparison to make the case for specific feedback on tool output in "How to scale agentic coding across your engineering organization," its guide to adopting tools like Claude Code.